**I inherited a Claude API account and suspect some jobs were already moved to batch. How can I tell from the usage data?**

Group the usage data by `service_tier`. That grouping separates the traffic that already goes through batch processing from the standard-tier traffic. A profile grouped only by model hides the split, so on its own it can't size your remaining batch savings. The distinction matters because the batch savings ceiling is 50% of spend on standard-tier requests that nobody is waiting on, and whatever already batches is outside that pool. Once the tiers are separated, look only at the standard-tier portion and ask the application's owners which of it can wait.